# Claude for Excel: common questions

**Do I have to copy my spreadsheet into another app to use Claude on it?**
No. Claude for Excel is an add-in that runs inside Excel, for Pro, Max, Team, and Enterprise plans. From there you can ask about open workbooks, debug errors, and build or populate models.

**Will changing an assumption break my formulas?**
Claude for Excel adjusts assumptions while preserving the formula relationships in the workbook.

**Can it use information from outside the workbook?**
It can, through connectors, which bring external context into your work. The available connectors include S&P Global, LSEG, and Daloopa.

**Do I need to call a Skill each time I want it?**
Skills are reusable task recipes, and Claude for Excel applies the ones that are enabled automatically while you work.

**What is the add-in called in the marketplace?**
Look for "Claude for Microsoft 365" on Microsoft AppSource. To install it for yourself, choose "Get it now" on that listing. Then open Excel, activate the add-in, and sign in with your Claude account.

**Does every user need a Claude account?**
Someone installing the add-in personally signs in with a Claude account. The exception is an organization that sends its AI traffic through an LLM gateway, Microsoft Foundry, Google Cloud Vertex AI, or Amazon Bedrock. There, the admin can deploy the add-in without individual Claude accounts.